**Base64 image block (Claude Messages API)**

A base64 image block embeds a picture directly in a request to Claude. At the outer level it has two keys, `type` set to `"image"` and `source`. The `source` object holds three: `type` set to `"base64"`, `media_type` naming the format (such as `"image/png"`), and `data` containing the encoded string. In Python, where `image_data` is the base64 text of the file:

```python
{
    "type": "image",
    "source": {
        "type": "base64",
        "media_type": "image/png",
        "data": image_data
    }
}
```